**One of our managed connectors vanished from Claude Desktop. Its entry lists OAuth scopes as an array. How should scopes be written?**

Write them as a single string. Claude Desktop v1.40609.0 (2026-08-27) deprecated several older forms in `managedMcpServers` entries:

- Replace `scopes` with `scope`, one space-separated string.
- Write `oauth` as `true` or as an oauth object, not as a number or a string.
- Replace `oauth.scopes`, or `oauth.scope` written as a list, with `oauth.scope` as one string.

The older forms were accepted until October 7, 2026, 12:00 PM Pacific Time. After the cut-off, an entry that uses them is rejected and that connector is unavailable until the entry is rewritten.